For an hour, a genealogy site's developer has searched her container for a token file. Her previous project ran on Kubernetes, where an identity token simply appeared inside the workload. The new family-history summarizer must reach the Claude API using the company's Okta identity, and no such file exists.

None will appear. In Workload Identity Federation (WIF), platform-native providers (AWS, Google Cloud, Kubernetes) expose a token in the runtime through a projected file or a local metadata endpoint. Okta offers neither. The workload has to call Okta's token endpoint itself: `/v1/token` under the custom authorization server's issuer URL, `https://<your-domain>.okta.com/oauth2/<auth-server-id>`, using the OAuth 2.0 `client_credentials` grant. Okta answers with a signed JSON Web Token (JWT). She passes that JWT to the Anthropic SDK as the identity token, through `identity_token_provider` in Python, and it is exchanged with Anthropic for a short-lived access token.